To help with testing and to make demos look realistic, the agent of the Long-Horizon Coding Agent Demo should seed the application it builds with realistic records. The author of the build plan supplies them, giving sample values for every entity type that the application manages. These values go in `<sample_data>`, the final element of `prompts/BUILD_PLAN_TEMPLATE.md` in anthropics/riv2025-long-horizon-coding-agent-demo, a repository built for the AWS re:Invent 2025 demo that is now archived and unmaintained.